Many applications never touch a credit token, because server-side fallback and client-side fallback on the Claude Messages API both apply the retry discount automatically. The manual work begins when your code catches a refusal and resends the request to another model itself. Your code then reads the token from the refusal's `stop_details`, copies it to the retry as `fallback_credit_token`, and opts in to the beta on each of the two requests. In Python the opt-in is this argument:

```python
betas=["fallback-credit-2026-07-01"]
```

This is direct use of fallback credit, a beta feature on select models.